# Worked Example: Three MCP Servers, Three TTL Values

Under the Model Context Protocol (MCP), notifications alone cannot tell a client how stable a list is: a tool list that changes daily looks the same as one that changes every second. SEP-2549 (created 2026-04-09, Final; later changes appear in the current MCP specification) closes that gap with `ttlMs`. This field is a server hint, in milliseconds and never below 0, of how long the client MAY cache a response before re-fetching, analogous to HTTP `Cache-Control` `max-age`. A second field, `cacheScope`, says who may cache. Each snippet shows only these two fields of a result, and the values are illustrative.

**Server A** changes its tools about once a day and returns this from `tools/list`:

```json
{ "ttlMs": 3600000, "cacheScope": "public" }
```

A response received at 10:00:00 SHOULD be considered fresh for 3,600,000 milliseconds, until 11:00:00. Because the scope is `"public"`, a shared gateway or proxy MAY cache it and serve it to any user.

**Server B** changes its tools every second:

```json
{ "ttlMs": 0, "cacheScope": "public" }
```

Zero means the response SHOULD be regarded as stale immediately. The client MAY call `tools/list` again each time it needs the list.

**Server C** limits caching of a `resources/read` result to the requester:

```json
{ "ttlMs": 5000, "cacheScope": "private" }
```

The requesting user's client SHOULD treat the result as fresh for five seconds after receipt, and only that client MAY cache it. A multi-tenant gateway MUST NOT serve a cached copy to a different user.